**`thinking.display` and progress updates on Claude Fable 5.1**

`thinking.display` determines whether a Claude API client receives Claude Fable 5.1's notes between tool calls, which say what it just found and what it is doing next. These notes arrive as progress-update `thinking` blocks.

- `"omitted"`, the default, leaves those blocks empty.
- `"updates"` fills them; render each non-empty block as a status line. This value is in beta and needs the `thinking-display-updates-2026-08-18` header.
- `"summarized"` returns the notes together with summarized reasoning.

```text
display: "updates"
```